To indicate which provider's API they use, people reporting a bug in Claude Code Action are given three options. AWS Bedrock is one, GCP Vertex is another, and the Anthropic First-Party API, listed first, is marked as the default. Each option is preceded by empty brackets, `[ ]`. The list appears under the heading "API Provider" in the "Bug report" issue template of the anthropics/claude-code-action repository on GitHub.